Finding out why deals are really won and lost can draw on four kinds of data, which differ in quality. Interviews with customers soon after they decide carry the most value and the least bias, whereas the sales team's CRM notes can be had at once but are biased. Surveys or exit interviews of churned customers add another view, and prospect surveys cover lost deals. This practice is win/loss analysis, which the competitive-brief skill in Anthropic's product-management plugin ranks as the most actionable form of competitive intelligence.